**Q: I've written plenty of postmortems. What exactly does the On-Call Kit want in a normal incident write-up in its log?**

A heading and four fields. In Anthropic's On-Call Kit (anthropics/oncall-kit), an incident entry in `lessons.md` has this shape:

```
## {{date}} · {{one-line title}} · #{{failure-class-tag}} · {{INC-nnn or thread link}}
- What happened: {{one fresh-reader sentence}}
- Root cause: {{mechanism, with evidence link}}
- Fix: {{what resolved it, who decided}}
- Gotcha / rule: {{the reusable lesson — the reason this file exists}}
```

The heading carries the date, a one-line title, a tag for the class of failure, and an incident number or thread link. What happened is a single sentence for a fresh reader. Root cause gives the mechanism and links to evidence. Fix records both what resolved the problem and who decided. The last field holds the reusable lesson, which the template calls the reason the file exists.